After a provider disconnects or a permission changes, a Claude API harness may need to stop offering a tool. Dropping the entry from `tools` is the wrong move: it produces the `tool_set_changed` break in the preserved-thinking prefix check, which verifies that the conversation before a replayed `thinking` block has not been edited. Leave the definition where it is, and answer any remaining call to that tool with a plain "not available" error. The withdrawal itself is expressed by sending a `tool_removal` block, available on models that accept mid-conversation system messages.